**Q: Code review question. A PR changes the system prompt on a Claude message thread by forking it and updating the fork. The model has preserved thinking. Approve?**

Ask for a change. Forking and then updating before the fork's first turn is a valid way to change `system` or `tools` in general, but it's the wrong route on a model with preserved thinking, because the fork retains the conversation's thinking blocks. For that case, read the SDK helper's params (`thread.params` in Python), set the new `system` or `tools`, leave the thinking blocks out of the messages, and create a new helper from the result. Message threads are a Claude API beta, enabled by the `message-threads-2026-08-12` header that the helper adds.